A contractor writing a note-taking bot for a sales team wants it to begin saving a Zoom meeting the moment the host allows it. The Zoom plugin in anthropics/knowledge-work-plugins shows an event-driven way to do this in its Windows Meeting SDK local recording example. It creates a `MeetingRecordingCtrlEventListener`, its own implementation of `IMeetingRecordingCtrlEvent`, and gives the constructor a lambda that runs when recording privilege is granted.

```cpp
g_recordListener = new MeetingRecordingCtrlEventListener(
    []() {
        // Called when recording privilege is granted
        attemptToStartRecording();
    }
);

SDKError err = g_recordController->SetEvent(g_recordListener);
if (err != SDKERR_SUCCESS) {
    std::cerr << "Failed to set recording listener: " << err << std::endl;
}
```

`SetEvent` registers the listener on the recording controller, and its `SDKError` result is compared with `SDKERR_SUCCESS`. The lambda calls `attemptToStartRecording()`, the example's function that checks permission and starts the recording.